Management guidance or consensus estimates form the Base Case of a three-statement model, growth above guidance with expanding margins forms the Upside Case, and growth below trend with compressing margins forms the Downside Case. Switching among the three is done with a dropdown toggle placed in the Assumptions tab, together with Excel's CHOOSE or INDEX/MATCH formulas. Claude is given this setup by the 3-statement-model skill, which Anthropic publishes in its anthropics/financial-services GitHub repository.